**Routing attestation events to different handlers**

*In my Python consumer, how do I know whether a Security posture attestation was added, edited, or removed?*

Read `action`. The Compliance API's Activity Feed uses one type, `org_security_control_attestation_updated`, for five kinds of event on an organization's attestation of a security control. Four come from a person (recording, changing, saving again, clearing), and the fifth is the attestation ending automatically:

```python
LABELS = {
    "attested": "recorded for a control that had none",
    "changed": "saved again with another value",
    "renewed": "saved again with the same value",
    "cleared": "cleared by a person",
    "lapsed": "ended automatically",
}
action = activity.get("action")
label = LABELS.get(action, action)
```

The fallback passes an unlisted `action` through unchanged. On or before October 23, 2026 (UTC), `changed` could also record a same-value save.